**Desktop Commander: which tools touch files and folders?**

Nine of the tools in Desktop Commander, the Claude marketplace extension for local file and terminal access, deal with files and directories:

```
read_file
read_multiple_files
write_file
write_pdf
create_directory
list_directory
move_file
get_file_info
edit_block
```

Going by their names, `read_file` and `read_multiple_files` handle reading, while `write_file` and `write_pdf` handle writing. The pair `create_directory` and `list_directory` covers folders, and the set is completed by `move_file`, `get_file_info` and `edit_block`. These are one part of a longer tool list, since Desktop Commander also has tools for searches, for processes and sessions, and for configuration and usage.